A terminal display of tool input while it is being generated takes two pieces in Python on the Claude API. First, filter the stream by event type and print each fragment with no newline, flushing immediately. Second, fetch the assembled message while still inside the `with` block. The names involved are `input_json`, `partial_json` and `stream.get_final_message()`. Here `my_tools` sets `eager_input_streaming` to `True`, so the printed JSON can be partial or invalid.

```python
with client.messages.stream(
    model="claude-opus-5-6",
    max_tokens=65536,
    tools=my_tools,
    messages=[{"role": "user", "content": "Write a long poem to poem.txt."}],
) as stream:
    for event in stream:
        if event.type == "input_json":
            print(event.partial_json, end="", flush=True)
    final_message = stream.get_final_message()

inputs = [block.input for block in final_message.content if block.type == "tool_use"]
```